# Textbook passage: flattening Compliance API activities into table rows

Activities from the Compliance API Activity Feed share six top-level fields, and those six make natural columns. The Python function below maps one entry of the `data` array to a row, using only the standard library.

```python
import json

CORE = {"id", "created_at", "organization_id",
        "organization_uuid", "actor", "type"}

def to_row(activity: dict) -> dict:
    return {
        "id": activity["id"],
        "created_at": activity["created_at"],
        "organization_id": activity["organization_id"],      # may be None
        "organization_uuid": activity["organization_uuid"],  # may be None
        "type": activity["type"],
        "actor_type": activity["actor"]["type"],
        "actor": json.dumps(activity["actor"]),
        "details": json.dumps(
            {k: v for k, v in activity.items() if k not in CORE}
        ),
    }
```

The string `id` is unique and serves as the key. `created_at` is an RFC 3339 string giving the time of the event, and `type` is a value like `claude_chat_created`. Whatever remains depends on the type, for example `claude_chat_id` or `claude_file_id`, and goes into `details`.

Both organization columns are nullable because an event unconnected to any organization, such as one that belongs to an account, has `null` there. For a copy of an activity, they identify the organization it was copied to. The two fields differ only in that `organization_uuid` is a UUID.

The actor is stored whole because it is a discriminated union whose fields change with `actor.type`. The documented values are `user_actor`, `api_actor`, `admin_api_key_actor`, `unauthenticated_user_actor`, `anthropic_actor`, `system_actor`, and `scim_directory_sync_actor`.

The row has no column for a file name. As of September 24, 2026, `filename` and `title` on file, project document, and artifact activities are always omitted, empty, or `null`, and that includes activities recorded before the date.